`glob` performs fast file pattern matching in Claude Managed Agents, using glob patterns to identify files. Its neighbor `grep` has a different target and a different pattern language: it searches text, using regex (regular expression) patterns. Both are built into `agent_toolset_20260401`, the prebuilt toolset, so an agent with that toolset fully enabled has each kind of search available.